**Q: I multiplied `end_time` from a `task_updated` message by 1000, assuming it was in seconds like most Unix timestamps, and got a date far in the future. What's actually in that patch?**

Drop the multiplication. In the TypeScript Agent SDK, `end_time` in the `patch` of an `SDKTaskUpdatedMessage` is a Unix epoch timestamp in milliseconds, so it compares directly with `Date.now()`.

The `patch` object describes a background task's state change, and all of its fields are optional:

```typescript
patch: {
  status?: "pending" | "running" | "completed" | "failed" | "killed";
  description?: string;
  end_time?: number;
  total_paused_ms?: number;
  error?: string;
  is_backgrounded?: boolean;
};
```

Any field can be absent from a given message, so check that `end_time` exists before computing something like `Date.now() - message.patch.end_time`.